**Hanover Park: a Claude marketplace plugin for investment firms**

Hanover Park is a plugin listed in the Claude marketplace. It connects Claude with the data that a user holds in Hanover Park, and its listing sums up the purpose in one line: "Run your investment firm in real-time with access to portfolio, accounting, performance and LP data." LP is short for limited partner, the term for an investor in a fund.

Through the plugin, users can view and work with their investment data across funds, across specific companies and across LPs. The connection comes with 12 tools. Grouped here by the words in their names, they are:

- Investors: `get_investor`, `list_investors`
- Portfolio companies: `get_portfolio_company`, `list_portfolio_companies`
- KPIs (key performance indicators): `get_kpi_collection_status`, `get_kpi_values`
- Funds, capital and fees: `get_fund_performance`, `get_capital_activity`, `get_management_fees`
- Accounting: `get_chart_of_accounts`, `get_profit_and_loss`
- User: `get_user_context`

Ten of the tool names begin with `get_`, and the other two begin with `list_`. The two `list_` tools concern investors and portfolio companies, and each has a singular counterpart: `list_investors` pairs with `get_investor`, and `list_portfolio_companies` pairs with `get_portfolio_company`. The names echo the four kinds of data in the listing's summary line, with a chart of accounts and profit and loss on the accounting side and fund performance on the performance side.